`anthropic.plan`, `anthropic.seat_type`, `anthropic.provider` and `anthropic.custom_base_url` are four attributes in Claude Code's OpenTelemetry (OTel) data. Claude Code 2.1.317, released on November 3, 2026, added them. They were added to all three kinds of OTel output that the release note named: metrics, events and spans.